**Reusing a file across plugins in one marketplace**

When two plugins in a Claude Code marketplace need the same file, put a symlink in the plugin directory that borrows it. While caching the plugin, Claude Code replaces a link to another part of the marketplace with a copy of the target's content, which is called dereferencing. A link whose target lies in the plugin itself stays a relative symlink and resolves to the cached copy at runtime. A target beyond the marketplace is ignored for security reasons. Borrowing across plugins does not work for local-path installs or for `command` sources using `copy` mode, the default.